**Sandbox reports in SSH sessions when the policy has no sandbox**

A Claude Desktop SSH session can report a sandbox that isn't running even though the organization's policy asks for none. This happens from version 4.16336.0 when the host's own managed settings enable the sandbox. The configuration has to arrive through device management, the Enterprise Admin Console, or a bootstrap server; otherwise the check is skipped, and a profile holding nothing but app-behavior keys doesn't qualify. The policy counts as having no sandbox when two things are true: `allowedWorkspaceFolders` is unset, and `allowedEgressHosts` contains `*`.